A museum's education developer has a mixed to-do list for Claude: a plain trivia question, a landscape photo to describe, an explanation in a teacher's voice and a follow-up to an earlier chat. She assumed each kind needed its own bulk job and began writing four submission scripts.

One Message Batch can hold all of them. The Message Batches API processes Messages requests asynchronously at 50% lower cost, and the requests in a batch can differ in kind. The Claude Cookbook example (October 8, 2024) submits a simple question, an image analysis request, a request with a system prompt and a multi-turn conversation together, each using `claude-sonnet-5-5`. With the Anthropic Python SDK, she builds each request as a dictionary holding `custom_id` and `params`, puts them in one list and submits once:

```python
import anthropic

client = anthropic.Anthropic()
batch_requests = [simple_request, image_request, system_request, multi_turn_request]
response = client.beta.messages.batches.create(requests=batch_requests)
```